A site reliability engineer is writing the shutdown handler for a Linux bot that sits in Zoom video sessions, and he wants to know which calls to make and in what order.

The Zoom plugin for Claude, in Anthropic's knowledge-work-plugins repository, ends its Zoom Video SDK for Linux example with three steps: leave the session, release SDK resources, then destroy the SDK object.

```cpp
video_sdk_obj->leaveSession(false);
video_sdk_obj->cleanup();
DestroyZoomVideoSDKObj();
```

The first call has the signature `leaveSession(bool endSession)`. It leaves the session, and the host can use it to end the session for all participants; the example passes `false`. Next, `cleanup()` releases the SDK's resources. Finally, `DestroyZoomVideoSDKObj()` closes the sequence that began with `CreateZoomVideoSDKObj()`, the call that produced `video_sdk_obj` at startup.